Luis has finished a two-week trial run of automated reviews on his team's billing service and now has to turn a dashboard figure into a monthly budget request.

The figure he needs is **Avg $/run**, found in the **Repository breakdown** table of Claude Code Review analytics at claude.ai/analytics/code-review. It is the estimated average cost, before credits, of the reviews that Claude posted. He multiplies it by the number of pull requests the repository opens in a month. If the repository will use **After every push** as its **Review runs** setting, he multiplies again by the typical number of pushes per pull request: 40 pull requests with 5 pushes each means 200 times the average. The average isn't fixed, since it moves with the size of the repository's pull requests and with the review level chosen.